After a warehouse reorganization, an operations developer must give the new loading dock its own Zoom Phone number and take a number away from a break room that no longer exists. In the Zoom Phone API she works with common areas, each identified by a `commonAreaId`, and two operations cover the move.

```
POST   /phone/common_areas/{commonAreaId}/phone_numbers                  assignPhoneNumbersToCommonArea
DELETE /phone/common_areas/{commonAreaId}/phone_numbers/{phoneNumberId}  unassignPhoneNumbersFromCommonArea
```

She assigns phone numbers with POST on the dock's `phone_numbers` path. She unassigns with DELETE on the break room's path, adding the `phoneNumberId` at the end. Both endpoints are recorded in `skills/rest-api/references/phone.md` in the partner-built Zoom plugin, found in Anthropic's knowledge-work-plugins repository. That file is meant for endpoint discovery, and it directs readers to the Zoom API Hub operation page for exact scopes.